**Why local edits don't reach a project's threads**

Suppose you upload a design document to a Claude Code project and then revise it on your laptop. The project still has the earlier version, because it stores a copy made at upload time. The revision reaches the project only through a second upload of the file. That upload prompts you about the existing name, and the answer that brings in the new version is **Replace**. This applies to Projects, the public beta feature on Pro, Max, Ultra, Team, and Enterprise plans.